**Q: Every week we add another entry to our banned-commands list for the Claude bash tool. Is there a better approach?**

Flip it into an allowlist. A blocklist misses any command you didn't anticipate, while an allowlist names what may run and refuses the rest. With the Claude API's bash tool (`bash_20250124`), your application executes what Claude requests, so validate each command before running it. A Python starting point:

```python
ALLOWED_COMMANDS = {"ls", "cat", "echo", "pwd", "grep", "find", "wc", "head", "tail"}
```

Split the command with `shlex.split` and reject it when the first token isn't in the set. This check supplements isolation and doesn't replace it. Token checks have gaps: in `cat data.txt|grep x`, the pipe stays hidden inside the token `data.txt|grep`. Keep the session in a container or virtual machine.